Millions of developers reach Claude through four places in GitHub Copilot: chat, the command-line interface, the coding agent and code review. Anthropic's page for a Code with Claude session makes this claim, and it adds that the group behind that delivery has become one of the most demanding users of the Claude Platform. That group is GitHub's Copilot team.